**Troubleshooting: setup problems with the Anthropic Python SDK**

*My project runs Python 3.9.* The `anthropic` package, Anthropic's Python library for the Claude API, requires Python 3.10 or later. Move to a supported interpreter, then run `pip install anthropic`.

*Code written for a 0.x release stopped working after an upgrade.* Version 1 of the SDK introduced breaking changes relative to the 0.x line. The v1 migration guide in the `anthropics/anthropic-sdk-python` repository on GitHub lists them, so compare your code against that list.

*I installed the `aws` extra, but my team uses Amazon Bedrock.* An extra is an optional dependency set named in brackets in the pip command, and AWS has two of them. The `aws` extra is for Claude Platform on AWS. For Bedrock, run `pip install "anthropic[bedrock]"`. Someone who made the opposite mix-up needs `pip install "anthropic[aws]"`.

*I installed `vertex`, but we use the Anthropic managed offering on Google Cloud.* The `vertex` extra, installed with `pip install "anthropic[vertex]"`, supports Claude Models on Google Cloud (Google managed). Claude Models on Google Cloud (Anthropic managed) calls for `pip install "anthropic[google_cloud]"`, spelled with an underscore.

*I can't find the extra for Microsoft Foundry.* You don't need one. A plain `pip install anthropic` already contains Foundry support, since it is part of the base package.